A travel newsletter uses an agent to condense articles. Editors always paste the exact link, and the developer is unsure which internet abilities the agent needs.

The Claude Managed Agents toolset `agent_toolset_20260401` has two web tools with different jobs. `web_search` searches the web for information and is used to find pages. `web_fetch` fetches content from a URL and is used to read it. Since the editors provide links, only fetching is required:

```json
{
  "type": "agent_toolset_20260401",
  "configs": [
    { "name": "web_fetch", "enabled": true },
    { "name": "web_search", "enabled": false }
  ]
}
```

If the newsletter later wants the agent to discover articles by topic, the developer would set `web_search` to `enabled: true` as well, letting the agent find pages with one tool and read them with the other.